Expired entries cluttering a Claude Files API list do not have to sit there for 30 days, and a file scheduled to expire next month can go today. One irreversible operation handles both. The file becomes inaccessible through the API shortly afterward, although Messages API calls already in progress, along with their tool uses, may still hold it. Anthropic's data retention policy governs the removal. The request to send is:

```http
DELETE /v1/files/{file_id}
```